**A teammate keeps saying "thinking titles" in our Claude API planning meetings. What are they, in plain terms?**

A thinking title is a brief status line describing what Claude is working on at that moment, such as "Outlining the provisioning and replication setup step." The Messages API streams these lines while Claude is still reasoning, before the answer text shows up, which gives your interface something to display during a long stretch of thinking.

The feature is in beta. To receive titles, stream the request, set `thinking.display` to `"titles"`, and include the `thinking-display-titles-2026-12-01` beta each time. They work on Claude 4 and later models, and they are not available in Managed Agents.